A firmware engineer is writing a driver from a long hardware datasheet in PDF form. Only the first few pages matter for today's task, and she does not want the whole document filling the conversation.

Claude Code 2.1.30 added a `pages` parameter to the Read tool, Claude's tool for reading files. For PDFs, the parameter allows a specific page range to be read. This example covers pages one through five:

```
pages: "1-5"
```

The same release changed what happens when a large PDF is referenced with an `@` mention. A PDF of more than 10 pages now returns a lightweight reference instead of being inlined into context. Her datasheet is well past 10 pages, so mentioning it with `@` yields the reference, and the `pages` parameter lets the range she needs be read.